A Python developer wrote her own file-opening helpers so a model could read a C project and save a risk write-up, and the glue code keeps growing. The Python Claude Agent SDK supplies Claude Code's built-in file tools instead. The threat-modeling agent in the Claude Cookbook vulnerability detection recipe (April 22, 2026) is set up with one options object:

```python
MODEL_NAME = "claude-opus-4-7"

tm_options = ClaudeAgentOptions(
    model=MODEL_NAME,
    cwd=str(TARGET_DIR),
    system_prompt={"type": "preset", "preset": "claude_code", "append": ENGAGEMENT_CONTEXT},
    allowed_tools=["Read", "Write", "Edit"],
    disallowed_tools=["Bash"],
    permission_mode="acceptEdits",
)
```

`TARGET_DIR` is the path of the code under review, and `ENGAGEMENT_CONTEXT` is a string recording the assessment's scope. The agent reads the code and writes `THREAT_MODEL.md`, while `Bash` is disallowed. She passes `tm_options` to `ClaudeSDKClient` and points `TARGET_DIR` at a checkout she is authorized to assess.